Whiteboards in Claude Meetings (beta) are among the ephemeral, short-lived artifacts the Claude Code team uses. When the team joins a call with Claude, it asks Claude to start a whiteboard so that it can visualize the discussion and track its collective thoughts. According to Kevin Martin's December 16, 2026 claude.com article, the whiteboard often becomes raw input for another working session, and the team discards it once it has been processed.